When Git still can't connect over SSH under Claude Code's Bash sandboxing after you have checked the host, proxy, key file and agent, take the SSH paths back out of `sandbox.filesystem.allowRead` and pick one of two routes. You can change the remote to HTTPS, working in a terminal outside Claude Code. Or you can let fetch, pull and push run unsandboxed, accepting that they can then contact any host, and ask Claude not to use `cd` or `git -C`, which can leave them sandboxed. That second route means listing `git fetch *`, `git pull *`, and `git push *` in `sandbox.excludedCommands`.